An employment lawyer at a retail company handles dozens of cases and wants to know exactly which case-related actions Claude could take in her team's system: opening one, looking one up, posting progress, and adding or removing her own written remarks.

Her team uses LawVu, a platform for in-house legal teams that includes matter management. The tool list for the LawVu integration in the Claude marketplace includes these matter tools:

- `create_matter`
- `get_matter`
- `get_matter_creation_schema`
- `join_matter`
- `add_matter_status_message`
- `delete_matter_status_message`
- `create_matter_legal_note`
- `delete_legal_note`

The names line up with her questions. For opening and looking up, there are `create_matter` and `get_matter`. Status messages have both an add tool and a delete tool. Legal notes have a create tool and a delete tool, and the delete tool is named `delete_legal_note`, without the word "matter".